The day after a Claude Enterprise organization applied the HIPAA configuration, its engineers' local Cowork tasks lost access to a package registry. The administrator is puzzled because that domain is plainly listed among the extra allowed ones.

The likely cause is the **Domain allowlist** selection. If **All domains** is still selected when the organization applies the HIPAA configuration, the virtual machine where Cowork (local mode) runs shell commands reaches only `anthropic.com` and `claude.com` hosts, plus the OpenTelemetry collector if Cowork monitoring is set up. Entries in **Additional allowed domains** have no effect.

An Owner undoes this in **Organization settings > Capabilities** by selecting a different **Domain allowlist** option. Making the change beforehand avoids the problem. The Owner should also check **Allow network egress**, because applying the unified configuration turns it off unless an Owner accepted its terms.